`DocumentBlockParam` represents a document block, such as a PDF, in the Claude Java SDK. Its builder's `.source(...)` accepts a `Base64PdfSource` built with `.data(base64String)` or a `UrlPdfSource` built with `.url(...)`. A `.title(...)` call names the document and can be skipped, since the title is optional.

```java
import com.anthropic.models.messages.DocumentBlockParam;

DocumentBlockParam doc = DocumentBlockParam.builder()
    .source(Base64PdfSource.builder().data(base64String).build())
    // or .source(UrlPdfSource.builder().url("https://...").build())
    .title("My Document")        // optional
    .build();
```